**AWS trust configuration for Claude Code GitHub Actions on Amazon Bedrock**

The AWS trust configuration lets Claude Code GitHub Actions authenticate to Amazon Bedrock with GitHub's OpenID Connect (OIDC) token. Add a GitHub OIDC identity provider in your AWS account with these values:

- Provider URL: `https://token.actions.githubusercontent.com`
- Audience: `sts.amazonaws.com`

Next, create an IAM role that this provider trusts as a web identity, and restrict its trust policy to your repository with a subject condition such as `repo:your-org/your-repo:*`. Save the role's ARN as the repository secret `AWS_ROLE_TO_ASSUME`.